Claude for Excel has a reported problem on Windows. Following the September and October 2026 Microsoft 365 updates on that platform, some users found their chat history and their uploaded skills missing from the Claude add-in. The issue was described as affecting some users, not all of them. Anthropic stated that it was working with Microsoft to solve it.